`anthropic_beta_` begins the name of most Managed Agents resource types in Anthropic's Terraform provider, itself a beta release. Seven examples are `anthropic_beta_agent`, `anthropic_beta_environment`, `anthropic_beta_deployment`, `anthropic_beta_vault`, `anthropic_beta_vault_credential`, `anthropic_beta_memory_store` and `anthropic_beta_memory`. Skills break the pattern, as their type is `anthropic_skill`. The Terraform Registry lists any further types and the data sources. Amazon Bedrock configurations use a separate set of types.